**How do I recognize Anthropic's identity in my key's audit log?**

*I'm writing a CloudTrail filter for the customer-managed key on our Enterprise Frontier Safeguards workspace. Which fields tell me that an outside call came from Anthropic?*

With Enterprise Frontier Safeguards (EFS, in beta on Claude Platform), every call to your key from outside your team should come from the identity named on the setup page for your key's service. In AWS CloudTrail, that identity has two markers:

- `userIdentity.accountId` is `915198916910`.
- `userIdentity.principalId` ends in `:anthropic-cmek`.

The second marker is a suffix, so match the end of the value. These calls appear once the key takes effect. If the log shows a caller that is neither your team nor this identity, contact your Anthropic account team.